**What Anthropic's cost optimization cookbook contains**

The cookbook titled "Cost optimization on the Claude API" takes the form of a runnable notebook. It starts from a working agent, applies cost levers to it one at a time, and shows the cost per task after each step. The levers come from Anthropic's guide to optimizing for cost and intelligence on the Claude Platform, where a lever is any control that changes spend, such as prompt caching or effort. The notebook is published at platform.claude.com/cookbook/cost-optimization-cost-optimization.